**Q: My agent has three MCP servers: GitHub, a database, and Slack. I'd like all the GitHub tools approved, but just one tool each from the others. Can the Claude Agent SDK mix those?**

Yes, the `allowedTools` option auto-approves MCP tools one by one or by wildcard, and a single list can hold both. TypeScript:

```typescript
allowedTools: [
  "mcp__github__*",
  "mcp__db__query",
  "mcp__slack__send_message"
]
```

Python's `ClaudeAgentOptions` calls it `allowed_tools`:

```python
options = ClaudeAgentOptions(
    mcp_servers={
        # your servers
    },
    allowed_tools=[
        "mcp__github__*",
        "mcp__db__query",
        "mcp__slack__send_message",
    ],
)
```

This allows every tool from the `github` server, only `query` from `db`, and only `send_message` from `slack`. The `*` saves you from listing each GitHub tool individually.